**Client session in the MCP Python SDK**

The client session in the MCP Python SDK is the connection to an MCP server, and it handles the low-level communication with that server. It comes with one obligation: its resources need careful cleanup when the program shuts down. For this reason the Claude Academy course "Claude with Amazon Bedrock" wraps the session in a custom MCP Client class, which manages the cleanup automatically.